To expose a Python function as an MCP (Model Context Protocol) tool, two steps are needed in the pattern from Anthropic's mcp-builder skill. The server object is created first, with its name passed in: `mcp = FastMCP("service_mcp")`. Next comes an async function such as `async def tool_function(params: InputModel) -> str:`, in which `InputModel` is a Pydantic model describing the input. Placing `@mcp.tool(name="tool_name", annotations={...})` directly above that function registers it. This is how FastMCP, the MCP Python SDK's framework, handles initialization and tool registration.